**Do I need to add my own version number to an agent's name in Terraform?** *I was about to use suffixes like `-v2` to keep revisions apart.*

There's no need for that scheme, because Claude Managed Agents agents are versioned on the server. When you manage one through the `anthropic_beta_agent` resource of the Anthropic Terraform provider (beta), every change publishes a new version. That holds whether you edit the system prompt, the model or the tools.

The resource exports a `version` attribute for pinning. For an agent resource labeled `assistant`, you can surface it like this:

```hcl
output "agent_version" {
  value = anthropic_beta_agent.assistant.version
}
```

Keep the name stable, and use that attribute when you want to pin to a specific version.